**Q: Our team already has its own handoff format in a runbook. I assume the claude-tag-oncall plugin makes Claude use its built-in layout anyway?**

No, your format wins. The `oncall-handoff` skill in Anthropic's claude-tag-oncall plugin (GitHub repository anthropics/claude-tag-plugins) includes a skeleton for handoff reports at `references/template.md`. By default, Claude copies its headings, follows the one-line guidance under each, and then deletes that guidance along with any heading that would have nothing under it. The skeleton gives way whenever the team's own process defines a different template. That can come from the team's playbook, a runbook, an imported custom-instructions doc, the oncall memory, or a person in the channel. A runbook format like yours is one of those cases, so Claude is told to use it.